**Q: If I share a Claude Code mod that calls a model, do I need to ship my own API key with it? Who ends up paying for those requests?**

You don't need to supply a key. The two methods that a mod uses to call a model, `$.model.complete` (which sends the mod's prompt on its own) and `$.model.fork` (which sends the current conversation plus the mod's prompt), both use the credentials of the Claude Code session they run in.

The person running the session therefore pays. Depending on how they're set up, the mod's model calls bill to their plan, their API key, or their cloud provider. That applies equally to both methods, so choosing one over the other doesn't change who is billed.